# Pairing session: a chat window that streams long answers

Ines and Tomas are adding Resumable Messages to a chat front end on the Claude API. The feature is in beta (header `resumption-2026-10-08`): a long turn pauses, and the client sends a resumption token back to continue it.

**Tomas:** After a resume, the start of the answer shows up twice.

**Ines:** That's expected. The resuming stream sends the incomplete block again from its first character and marks the repeated output `replayed: true`. Hide what the user has already seen.

**Tomas:** Then I'll drop those deltas as they arrive.

**Ines:** Drop them from the screen only. The block that you store is built from all of the deltas, including the replayed ones.

**Tomas:** What if the last response dies halfway through a block and has no token? `content` came back empty in my test.

**Ines:** An unfinished block is left out of `content`, so an empty list is possible. The partial output is in `incomplete_content`, or in the stream events of that block. You can display it, except when the stop is a `refusal`.

**Tomas:** Should I hold on to partial text at ordinary pauses too?

**Ines:** Yes. Save it in case you have to continue the turn without a token. Don't send `incomplete_content` items back in `messages`, though.

**Tomas:** And once we reach `end_turn` and the user types again?

**Ines:** Put the final `content` into the one `assistant` message that already holds this turn's blocks. Then add the new `user` message and send it with no token. The exception is `schema_enforcement_failed`, which is rare: throw that response away instead of appending it.